# How to finish an escalation with `/commercial-legal:escalation-flagger`

The escalation-flagger skill, part of the commercial-legal plugin in Anthropic's claude-for-legal repository, routes a contract issue to the right approver. After the issue has been characterized and matched against the team's escalation matrix (the table of who can approve what), three steps remain.

**Step 3: Name the approver.** The skill tells Claude to take a person or role from the practice profile, the team's configuration file at `~/.claude/plugins/config/claude-for-legal/commercial-legal/CLAUDE.md`. A vague instruction such as "escalate to legal leadership" is not acceptable. When the matrix names nobody for the situation, Claude is to say: "The escalation matrix doesn't cover [situation]. Suggest asking [GC name] who owns this." GC stands for general counsel.

**Step 4: Draft the ask.** The test for a finished draft is that the approver can decide from the message by itself, with no "let me pull up the contract." The template starts with three header lines: who receives the escalation, the channel (Slack, email or meeting, as the practice profile specifies) and the urgency. The body follows in this order:

1. One sentence of deal context.
2. A plain-English paragraph covering what the counterparty wants, why it is outside the standard and what the risk actually is.
3. An exact quote from the contract.
4. A quote from the playbook.
5. The options.
6. A brief recommendation.
7. A decision-by date, if there is a deadline.
8. A link to the full review memo.

**Step 5: Record the escalation.** Teams that use a ticket system or CLM (contract lifecycle management) approval workflows log it there. For other teams, the review memo gets a note that the escalation was sent, to whom and when, so the next person to open the memo sees its status.